Usefulness to the user decides the order in which competing apps appear in a Claude conversation, according to Anthropic. If two connected services could both help with a request, the person sees both and picks the one to use, and the same holds for any case where more than one could help: all are shown. Anthropic described this handling of Claude connectors in its announcement of April 23, 2026.